An insurance broker's automation script sends several changes to Claude's Slack configuration in one request. One value is refused. The developer starts writing rollback code, assuming that the valid values went through and must be undone.

No rollback is needed. The Claude Tag API, which manages whether Claude is on in Slack and how it behaves, treats a settings request as all or nothing. When it rejects a single setting, none of that request's settings are stored. This holds for channels and workspaces alike, so it covers both `client.beta.organization.claude_tag.slack_channels.update` and `client.beta.organization.claude_tag.slack_workspaces.update` in the Python SDK. The API is in beta and available only to Claude Enterprise organizations.

The practical consequence runs the other way: a valid change such as `{"enabled": False}` in the failed request didn't take effect. Fix the rejected setting and send the valid changes again along with it.